**What Claude Fable 5.2 costs compared with Claude Fable 5.1**

*My budget sheet has $10 in and $50 out per million tokens for Fable. I figured 5.2 would be the same or higher. Should I update it?*

Update it downward. Your figures are the Claude Fable 5.1 and Claude Mythos 5.1 prices, and the 5.2 models are cheaper. In USD per million tokens:

- Input: $8 on Claude Fable 5.2 and Claude Mythos 5.2, down from $10.
- Output: $40, down from $50.
- Prompt cache reads: $0.20, down from $0.25.

Claude Fable 5.2 and Claude Mythos 5.2 share these three rates, just as the two 5.1 models share the older ones.